**Q: When did the Claude Marketplace launch, and what does it actually bring together?**

Anthropic announced on September 23, 2026 that the Claude Marketplace was live as of that day. It brings three categories of offerings into one place: plugins and connectors, agents and products, and service partners. The first category is what teams add to expand how they use Claude. The second is Claude-powered software that customers can buy from other companies. The third consists of consulting partners and system integrators from the Claude Partner Network. Anthropic published the announcement under the title "Claude Marketplace: one place to discover plugins, agents, and services from our partners."